An engineering lead at a health data company has a folder of long write-ups from the specialists who read patient charts, each describing how one field really behaves in practice. Converting them into models and code would take his team weeks, and he wants to know how others handle it.

Carta Healthcare, which builds the Claude-powered clinical data abstraction platform Lighthouse, skips that conversion. Hannah Glaser, the company's Applied AI Applications Manager, said its clinical abstractors (the trained people who turn patient records into registry-ready data) "regularly hand us long explanations of how a specific data point works in practice." Describing what happens next, she said: "Instead of spending weeks translating that into data science models and custom code, we use that feedback directly in the prompts." The abstractors' own explanations therefore shape how Claude handles each registry field.